A continuation request is the new Messages API request sent after a stream is interrupted, and its shape depends on the Claude model generation. For Claude 4.6 and later models, the partial response goes inside a user message, along with an instruction to continue from where the model left off. For Claude 4.5 models and earlier, the partial response is included as the beginning of a new assistant message. The surrounding steps, saving the received content and streaming the rest, are the same for both groups.